To combine user-facing commands, specialized subagents, auto-activating skills, event handlers, external integrations and shared utilities in one Claude Code plugin, an author gives each its own place relative to the plugin root, following the manifest in this order:

```
.claude-plugin/plugin.json
commands/
agents/
skills/
hooks/hooks.json
hooks/scripts/
.mcp.json
scripts/
```

Both entries under `hooks/` serve the event handlers. Anthropic's plugin-structure skill, part of the plugin-dev plugin in claude-plugins-official, names this complete layout with every component type the full-featured plugin.